**Exercise: complete a Rust program that summarizes a PDF with Claude**

The listing below uses the Anthropic Rust SDK. It should store `report.pdf` with the Files API and then ask the model `claude-opus-5-6` for a summary. Assume that `client` is an SDK client. Four pieces are missing.

```rust
use anthropic::/* A */;
use anthropic::types::messages::{ContentBlockParam, DocumentBlockParam};

let upload = Upload::from_path("report.pdf").await?.content_type("application/pdf");
let file = client.files().upload(upload).await?;

let question = MessageParam::user([
    DocumentBlockParam::from_file_id(&file.id)/* B */,
    ContentBlockParam::text("Summarize this report."),
]);
let params = /* C */("claude-opus-5-6", [question], 16000);
println!("{}", client.messages().create(params).await?/* D */);
```

**Answers**

*A is `Upload`.* The type is imported as `use anthropic::Upload;`. The two block types come from a separate path, `anthropic::types::messages`.

*B is `.into()`.* The array given to `MessageParam::user` holds several content blocks, here a file reference and then a text prompt. The document block has to be converted, whereas the result of `ContentBlockParam::text(...)` is accepted as written.

*C is `MessageCreateParams::new`.* Asking about an uploaded file is a Messages API request, and this constructor assembles it. The message goes in as an array, `[question]`, between the model name and `16000`.

*D is `.text()`.* After `client.messages().create(params).await?` sends the request, this method on the response returns the text of Claude's reply.

With the blanks filled, the order of work is visible: build the `Upload`, send it through `client.files()`, put the returned ID into a document block, and send the message through `client.messages()`.